**Q: After Claude classifies a normal, non-spam message, what does the email-agent demo's `smart_classifier` listener in claude-agent-sdk-demos actually do with the result?**

The TypeScript example makes three independent checks on `classification`, the structured answer returned by `context.callAgent`:

```typescript
if (classification.suggestedAction === "star") {
  await context.starEmail(email.messageId);
}

if (classification.suggestedLabels) {
  for (const label of classification.suggestedLabels) {
    await context.addLabel(email.messageId, label);
  }
}

if (classification.priority === "high") {
  await context.notify(
    `${classification.category.toUpperCase()}: ${email.subject}\n${classification.reasoning}`,
    { priority: "high" }
  );
}
```

It stars the email when the suggested action is `"star"`, and it adds each suggested label if the optional list is present. A notification goes out only when the classified priority is `"high"`; that high-priority message carries the uppercased category, the subject and Claude's reasoning.